**Final Review in the doc-coauthoring skill**

Final Review is the step in Anthropic's doc-coauthoring skill that follows a pass in Reader Testing, the check of a document by a fresh Claude instance. Before completion, Claude does three things. It recommends that the user do a final read-through themselves, since they own the document and are responsible for its quality. It suggests double-checking any facts, links or technical details. It also asks the user to verify that the document achieves the impact they wanted.